For a Claude Code cloud session in which Claude makes most file edits and runs most shell commands unprompted, the permission mode to pick is Accept edits; this behavior holds in most cloud sessions, not all. The mode can also come from settings, because cloud sessions respect a `defaultMode` of `acceptEdits`:

```json
{
  "permissions": {
    "defaultMode": "acceptEdits"
  }
}
```